**Timeline: one night on the On-Call Kit paging ladder**

This hypothetical night follows the rules in `ONCALL.md`, the policy template of Anthropic's On-Call Kit (anthropics/oncall-kit). The template leaves the escalation timeout for the team to set, and this example assumes 10 minutes. It keeps the template's placeholder of 30 minutes for silence after an acknowledgment.

- **02:00.** During triage Claude holds two page-severity findings at once. The policy's normal answer is two pages and two log entries. Here correlation (triage step 3b) points to a single cause, so one page goes out naming both symptoms.
- **02:04.** A bot posts in the thread and someone adds an emoji that isn't the team's designated reaction. Neither is an acknowledgment, and more alert traffic wouldn't be one either. The policy requires an explicit affirmative from a person.
- **02:10.** The timeout expires and the finding escalates to the next handle up the ladder. That happens once and never loops.
- **02:13.** An engineer writes "on it". This counts, as "ack" or the designated reaction would.
- **02:43.** Nothing has followed and the page condition persists. This state is called ack-then-silence. The policy has Claude post exactly one nudge in the thread, naming the signal that is still firing, and add a line to `paging-log.md`. It forbids Claude from re-paging an acked incident on its own.
- **03:05.** The signal clears.
- **03:40.** The signal trips again. The policy calls this re-fire after ack and treats it as a new paging decision with its own `paging-log.md` entry, since the 02:13 acknowledgment doesn't cover a new firing.